An organization that has Zero Data Retention enabled cannot run Claude Code cloud sessions on its own infrastructure, and neither can one that has the HIPAA configuration applied. Either condition alone is enough, even on a Team or Enterprise plan, where the public beta is otherwise offered. The feature that these two configurations rule out is self-hosted environments, so check for both before planning a rollout.